**Detecting images and documents in a prompt hook**

*Can my Claude Code `UserPromptSubmit` hook tell if someone sent a screenshot with their message? And can it read the session's name?*

On v2.1.348 or later, the hook's input includes an `attachments` array covering images and documents sent with the prompt. Each entry has a `type` of `image` or `document`, and it can also have a `media_type` and, for a saved image, a `file_path`. Those last two aren't guaranteed, so treat them as optional. Files referenced by path, such as with `@`, aren't listed in `attachments`.

For the name, look at `session_title`. `UserPromptSubmit` hooks receive that field when the session has a custom title.